An IT administrator prepares a monthly report on who in the company uses Claude and what each person costs. She copies the figures by hand and would like a .NET job to gather them, along with group and role information.

The Admin API fits, through version 12.52.0 (2026-09-30) of the Anthropic C# SDK. That release added several areas to the Admin API: Claude Enterprise analytics, spend limits, RBAC (role-based access control) groups and roles, per-user usage and cost reports, and Plugins and Plugin Marketplaces. The per-user usage and cost reports, part of Admin API analytics, supply her monthly figures, and the RBAC groups and roles supply the rest. Version 12.52.0 also made the Organization API endpoints generally available (GA).